A podcast hosting service suggests episode titles from show notes. The prototype used the largest Claude model at hand, nobody revisited the choice, and creators now find the suggestion box sluggish. One engineer proposes swapping in a smaller model this afternoon.

The model may well be larger than the task needs, but the way to find out on the Claude API is a sweep. Model and effort are varied together on the project's eval, the set of tasks that checks quality, with the current setup timed beside each candidate in the same run.

Two cautions apply to the quick swap. A faster model isn't automatically a faster task, so the number that matters is time per completed title suggestion. Moving to another model is also a migration, and the service should plan it as one.